# Briefing: what the ip-legal matter-workspace skill leaves to others

**Subject.** The matter-workspace skill in the ip-legal plugin of Anthropic's claude-for-legal repository describes itself as a thin file-management layer. It keeps each matter (one client or engagement) in its own folder and tracks the active one on the `Active matter:` line of the practice-level CLAUDE.md. It names four jobs that it does not do.

**Conflicts.** The skill runs no conflicts check. That responsibility stays with the practitioner or the firm, and the intake for a new matter records only what the user declares.

**Retention.** Closing a matter archives it and deletes nothing. The skill does not enforce retention, and it treats retention policy as out of scope.

**Output routing.** Substantive skills, the ones that produce the legal work, choose where to write and what to write. The matter-workspace skill supplies one piece of information to them: which matter folder is active. It does not auto-route their outputs.

**Cross-matter judgment.** The practice-level CLAUDE.md carries a `Cross-matter context:` flag that controls reading across matter folders. The skill reads that flag and follows it, without deciding whether such access is appropriate.

**Working with no matter selected.** A practitioner who wants to work at practice level only, detached from any active matter, runs:

```
/ip-legal:matter-workspace none
```

The command sets the line in the practice-level CLAUDE.md as follows and confirms with the user:

```
Active matter: none — practice-level context only
```

That line is the single source of truth for the active matter, and no separate state file exists.